Noor's research agent, built on the Claude Agent SDK, produced a wrong summary. Her traces show that it fetched a web page, but she needs to see what came back.

`OTEL_LOG_TOOL_CONTENT=1` adds a `tool.output` span event on `claude_code.tool`, the span that wraps each tool invocation. That event can contain file contents, Bash output, and results from MCP tools, WebFetch, and WebSearch. Each attribute is truncated at 60 KB by default, and `CLAUDE_CODE_OTEL_CONTENT_MAX_LENGTH` changes that limit.

The variable requires tracing, which is in beta and is enabled with `OTEL_TRACES_EXPORTER` plus `CLAUDE_CODE_ENHANCED_TELEMETRY_BETA=1`. It governs the span event only: span attributes carry tool content under their own gates. Since tool output is the very data the agent handles, Noor should leave the variable unset unless her observability pipeline is approved to store it.